`networkPolicy.egress.mcpServers`, set at the top level of the values for the Claude Enterprise MCP tunnel Helm chart, matters when the chart's egress policy is on. While the list is empty, a default rule allows all pods in the release's namespace. The first entry ends that rule. If you are adding a server to an empty list, include your other MCP servers in the same edit, then apply the change.